Marta runs operations for a small logistics firm, and her afternoons disappear into jobs that need a lot of sitting and waiting. She asks a question, reads the answer, asks the next one, and cannot leave her desk until the whole thing is done. What she wants is to describe a job once, go to her warehouse walk-through, and look at the outcome later.

Claude Cowork is built for that pattern. It is for handing off work that she can steer from anywhere. Marta briefs Claude on the task, steps away, and comes back to results that are ready for her review. Her part moves to the two ends of the job: a clear brief at the start and a check of the results at the finish, with the option to steer in between.